A contribution to the Zoom Developer Platform Agent Skills is expected to have every claim verified with official documentation, code examples that work and have been tested, and known limitations documented prominently. It should link to official resources, and its examples should stay simple and practical. These expectations belong to the "Do" list under Quality Standards in CONTRIBUTING.md of the partner-built Zoom plugin, found in the GitHub repository anthropics/knowledge-work-plugins.